A before-and-after check shows whether a workload really switched from its static Claude API key to Workload Identity Federation. Before: federation is configured, `ANTHROPIC_API_KEY` is still present, and the key is the winning credential, which SDK debug logs can also reveal. After: the key has been removed from CI secrets, the container environment and shell profiles, and the federation source should win. Both readings come from one CLI command, first run from inside the workload: `ant auth status`.